A team running translation workers across old and new servers wrote a script to pull a test token before connecting to the Claude API. The script keeps capturing extra text around the token, and the output looks different from host to host.

When verifying Workload Identity Federation with SPIRE, the way to extract the JWT-SVID (the workload's signed identity token) depends on the SPIRE version. With `-output json`, the result is a JSON array of two elements, the SVID response and the bundle response, and `jq` pulls out the bare token:

```bash
spire-agent api fetch jwt \
  -audience https://api.anthropic.com \
  -socketPath /run/spire/sockets/agent.sock \
  -output json \
 | jq -r '.[0].svids[0].svid'
```

SPIRE versions lacking the `-output` flag print a labeled block instead, and `awk` isolates the token line:

```bash
spire-agent api fetch jwt \
  -audience https://api.anthropic.com \
  -socketPath /run/spire/sockets/agent.sock \
 | awk '/^[[:space:]]*eyJ/{print $1; exit}'
```